**A quick lookup shouldn't sit behind a pause**

Consider a response on the Claude Messages API that asks for a file read and also asks to pause while a build runs. The file's contents are ready in a moment, yet they can only travel in the one `user` message that answers all of that response's calls. Sitting on the pause would keep the file from Claude for just as long. The application therefore answers the `wait` call of async tools straight away. A server tool call or MCP connector call with no result counts as another call in the same way.